To make a Helm install of a Claude Enterprise MCP tunnel serve its new certificate after setup added a certificate authority (CA), restart the deployment, but only once the CA is shown to have signed the server certificate. The `&&` chain below enforces that: a failed OpenSSL 3 check skips the restart. Both `ca.crt` and `tls.crt` come from the Secret named `mcp-tunnel`, or your own install name. On research preview tunnels, this applies from release 3.0.0.

```bash
kubectl -n mcp-tunnel get secret mcp-tunnel -o jsonpath='{.data.ca\.crt}' | base64 -d > ca.crt
kubectl -n mcp-tunnel get secret mcp-tunnel -o jsonpath='{.data.tls\.crt}' | base64 -d |
  openssl verify -no-CApath -no-CAstore -CAfile ca.crt &&
  kubectl -n mcp-tunnel rollout restart deployment/mcp-tunnel &&
  kubectl -n mcp-tunnel rollout status deployment/mcp-tunnel
```